**What situations is the HubSpot integration for Claude meant for, and does it say anything about access rights?**

The HubSpot listing in the Claude marketplace names four uses: pre-call prep, pipeline reviews, campaign attribution and full account visibility. On access rights, the listing describes the integration as "Permission-aware, real-time, secure." Those three adjectives are the listing's own characterization of the product. A rep getting ready for a customer call, a manager reviewing open deals, or a marketer looking at campaign attribution would each fit one of the uses it names, all working with HubSpot data from inside Claude.